**Q: Our research lives all over the place: the tracker's in Airtable, transcripts are in Google Drive, and we debrief in Miro. Can Claude Cowork actually work with all of that, or am I copying and pasting?**

It can work with those systems directly. You add a connector for each tool you want Claude to use, and you control the permissions and access. For interview synthesis, the three play these roles:

- **Airtable:** Claude reads the research tracker, which keeps findings, participants and tags linked to the sessions they came from.
- **Google Drive:** Claude reads the transcript docs in the study folder, then writes the findings doc back.
- **Miro (optional):** Claude puts the themes on a board as sticky clusters for your workshop debrief.

If you don't need the board, leave Miro unconnected.